Managing Zoom plans through the API covers subscribing an account to a plan, adding an additional plan for a subaccount, updating or canceling base and additional plans, and checking plan information and usage. The Zoom plugin's classic scopes reference in anthropics/knowledge-work-plugins associates all of these with one classic OAuth scope, the only entry in its Billing category. That scope is `billing:master`, whose description reads "View and manage sub account's billing info".